A nightly job that Samuel maintains for a publishing house reads one Claude spending cap by ID. Because it only reads, he wrote no handling for a forbidden response, and he now wants to know which failures to expect.

The Claude API's beta Get Spend Limit endpoint, `GET /v1/organizations/spend_limits/{spend_limit_id}`, lists one error code of its own: `spend_limits_admin_api_writes_not_enabled`, returned with HTTP status 403. Although the name mentions writes, the code is listed for this GET request, so a read-only job should handle it. Like any method, the endpoint can also return the API's general HTTP errors. Samuel adds one branch for that 403 code, read from `error.details.error_code` in the response body, and a fallback branch for the general errors.